A business journalist drafting a profile of a software company wants to say how its shares have done since January and over twelve months, where the price sits between its highs and lows, and how strongly it moves with the market. The price performance step of `/research-equity` addresses each of these. The command is part of the partner-built LSEG Financial Analytics Plugin in Anthropic's financial-services GitHub repository.

To assess price performance, it calls `qa_historical_equity_price` for one year of history. From that series it computes YTD (year-to-date) return, 1Y return, the 52-week range and beta, a measure of how a stock moves relative to the market. This step covers the one-year view; a separate step of the same command, using `tscc_historical_pricing_summaries`, handles recent daily detail.